**Comparison: three Custom UI listeners in Zoom Windows Meeting SDK v6.7.2.26830**

The partner-built Zoom plugin's Virtual Method Implementation Guide (anthropics/knowledge-work-plugins) spells out the methods of three Custom UI event interfaces. They differ in size and in what they report.

**Manager events.** `ICustomizedUIMgrEvent`, declared in `customized_ui_mgr.h`, reports only destruction. Its three methods are always required: `onVideoContainerDestroyed(ICustomizedVideoContainer* pContainer)`, `onShareRenderDestroyed(ICustomizedShareRender* pRender)` and `onImmersiveContainerDestroyed()`.

**Video container events.** `ICustomizedVideoContainerEvent`, from `customized_video_container.h`, is the largest, with six required methods. Four of them concern one video render element:

- `onRenderUserChanged(IVideoRenderElement* pElement, unsigned int userid)`
- `onRenderDataTypeChanged(IVideoRenderElement* pElement, VideoRenderDataType dataType)`
- `onVideoRenderElementDestroyed(IVideoRenderElement* pElement)`
- `onSubscribeUserFail(ZoomSDKVideoSubscribeFailReason fail_reason, IVideoRenderElement* pElement)`

The remaining two take no element: `onLayoutNotification(RECT wnd_client_rect)` and `onWindowMsgNotification(UINT uMsg, WPARAM wParam, LPARAM lParam)`. The data type reported by `onRenderDataTypeChanged` has three values, `VideoRenderData_Video`, `VideoRenderData_Avatar` and `VideoRenderData_ScreenName`.

**Share render events.** `ICustomizedShareRenderEvent`, in `customized_share_render.h`, requires three methods. `onSharingContentStartReceiving()` marks the start of receiving shared content, and `onSharingSourceNotification(unsigned int nShareSourceID)` reports a changed share source or closed sharing. The third, `onWindowMsgNotification(UINT uMsg, WPARAM wParam, LPARAM lParam)`, has the same name and parameters as the video container's method but delivers messages from the share render's child HWND (child window handle).

All three headers sit in `SDK/x64/h/customized_ui/`. That folder also holds `customized_immersive_container.h`, which declares the fourth interface, `ICustomizedImmersiveContainerEvent`.